No approval prompt and no tool run during a test of an MCP App in Claude has several possible explanations. First eliminate the causes on the developer's side, for example asking for the change in the message that opened the app, or passing `app.registerTool` an `inputSchema` that isn't a schema object. If you have ruled out every such cause of Claude finding no tools, the remaining possibility is that your organization has no access to app tools, the tools registered in a view (the app's rendered UI). Build the app so that it works without them, because the rest of the view keeps running in such an organization.